**Lab notebook: counting threads in a delegation session (Python SDK)**

*Aim.* Track which session threads exist while a lead agent in Claude Managed Agents (beta, header `managed-agents-2026-04-01`) handles a code change. A session thread is one agent's event stream, with its own conversation history.

*Setup.* `reviewer_agent` and `test_writer_agent` already exist. The `multiagent_20261001` type rules out Amazon Bedrock, which takes only `coordinator`.

```python
lead_agent = client.beta.agents.create(
    name="Engineering Lead",
    model="claude-opus-5-6",
    system="You coordinate engineering work. Delegate code review to the reviewer agent and test writing to the test agent.",
    tools=[{"type": "agent_toolset_20260401"}],
    multiagent={
        "type": "multiagent_20261001",
        "subagents": {
            "type": "enabled",
            "predefined_agents": [
                {"type": "agent", "id": reviewer_agent.id},
                {"type": "agent", "id": test_writer_agent.id},
            ],
        },
    },
)
```

*Why this task.* Reviewing code and writing tests are well-scoped jobs that serve one goal, which is the kind of complex work multiagent coordination suits. Independent subtasks, such as analyzing separate files, can run simultaneously, and the lead synthesizes the results.

*What to expect at each stage.*

- **Before delegation:** the lead reports in the primary thread, the session-level event stream. Listing subagents does not spawn their threads.
- **On delegation:** additional threads are spawned at runtime for the subagents.
- **On a follow-up:** if the lead asks the reviewer to look again, the message goes to a subagent that has kept everything from its earlier turns, because its thread persists.
- **On a workflow run:** more threads are created. This can happen even though the code omits `workflows`, since dynamic workflows are enabled by default with this type and let the agent plan large work that runs many agents in the background. Turn workflows off to exclude that case.